Removing one segment from the SDK call path is the code change that moves Skills API calls on the Claude API out of the beta namespace when leaving `skills-2025-10-02`. Java and Rust code drops `beta()` from `client.beta().skills()` to get `client.skills()`. C# and Go code turns `client.Beta.Skills` into `client.Skills`. In PHP, `$client->beta->skills` shortens to `$client->skills`. Where the call was `client.beta.skills`, as in Python, the result is the non-beta namespace `client.skills`.